**Where the suggested genome and nf-core command come from**

A researcher preparing GEO data with the nextflow-development skill in Anthropic's bio-research plugin receives a suggested genome reference and a suggested `nextflow run` command before the pipeline is launched. Both appear in the same step that writes the samplesheet, which follows the format that the target nf-core pipeline requires. That step is the `samplesheet` command of `sra_geo_fetch.py`, shown here for study GSE110004:

```bash
python scripts/sra_geo_fetch.py samplesheet GSE110004 \
    --fastq-dir ./fastq \
    -o samplesheet.csv
```